Webhook endpoints and webhook subscriptions each get a pair of tools in a Claude marketplace plugin that turns documents into structured data, in the words of its tagline. For endpoints, the pair is `create_webhook_endpoint` and `delete_webhook_endpoint`. For subscriptions, it is `create_webhook_subscription` and `delete_webhook_subscription`. The plugin that includes these four webhook tools is Extend.